In her first week as a junior developer, Amara sees a long list of her team's coding rules and cannot tell which ones she must follow and which are only suggestions.

Her team uses the Qodo Skills plugin, which connects Claude Code to the Qodo platform, and its rules are sorted by severity into three levels:

- ERROR rules are mandatory.
- WARNING rules are recommended.
- RECOMMENDATION rules are optional.

The labels need careful reading, because the level called RECOMMENDATION is the optional one, while "recommended" is the meaning attached to WARNING. Amara can therefore read each rule's severity to know its weight: she must satisfy an ERROR rule, she is advised to follow a WARNING rule, and she may choose whether to apply a RECOMMENDATION rule.